A Pro plan user who wants Claude Code to orchestrate parallel subagents first enables the feature in `/config`. That step isn't needed on Max, Ultra, Team, or Enterprise, or with Claude Code via the API, where it is on by default. Admins of an organization control availability in settings and may turn the feature off through managed settings. These rules govern access to dynamic workflows.